A developer is building a tool that reads an entire monorepo and writes long refactoring plans. It runs on Claude Opus 4.8 today, and he wants stronger results without a higher per-token price.

Claude Opus 5 fits. It launched on July 24, 2026, as a step-change improvement over Claude Opus 4.8, and its model ID is `claude-opus-5`. The price is $5 / $25 USD per MTok (million tokens), the same as Claude Opus 4.8.

For a large codebase, the capacity figures matter. Claude Opus 5 has a 1M token context window, which is both the default and the maximum, and it supports 128k max output tokens for long plans. Thinking is on by default with Claude Opus 5, so his requests get it without his turning it on.